A QA tester on Ubuntu wants Claude to click through a desktop program on her screen, pressing buttons and checking what appears. She goes through the Claude desktop app looking for the switch and suspects a missing package.

The feature she wants is Computer Use, which is app and screen control. It isn't available in the Linux beta of the Claude desktop app, so her installation isn't at fault. What the Linux app does offer is Chat, Cowork (for longer agentic work) and Claude Code, the last with parallel sessions, visual diff review, an integrated terminal and editor, and live app preview. She should plan her testing on Linux without app and screen control in the desktop app.